Two teammates compare errors from Claude in Slack. Jonas got "The API rejected the request as invalid, so I couldn't finish this turn. Mention me to retry." Mei got "Something went wrong starting a session. Try again in a moment." They assume each needs its own fix.

In Claude Tag, the two messages describe different moments but share a remedy. Jonas's message behaves the same way as the catch-all error, "Something went wrong and I couldn't finish this turn. Mention me to retry.", which Claude posts when a turn stops mid-task. Mei's message means that the session, Claude's run of work for the thread, never started. The retry is the same either way: mention `@Claude` in the same thread. A turn that stopped mid-task picks up where it left off. If the message repeats on every retry, give feedback from the thread where it happened.